Which Flipsnack account can Claude reach when it lists, updates or shares digital flipbooks? Only the one that the user signed in with, because each call is restricted to that account. The sign-in happens through OAuth with the user's Flipsnack account, and the requests go through the API that Flipsnack itself provides. This is how the Flipsnack connector in the Claude marketplace handles authentication and the scope of its calls.